**What does having an eval actually buy me when cutting costs on Claude? I figured it was only a safety net at the end.**

It changes the order of the work. Picture every pairing of a Claude model and an effort level as a cell in a model × effort grid. An eval lets you detect when a stronger model at lower effort is the cheaper cell at equal-or-better quality. Because that result is measurable, an eval-driven cost search walks model and effort early instead of saving the model for last.

Teams without an eval are in a different position: for them a model swap is the riskiest change and comes after everything else. During the walk, re-verify prompt-cache health after each step, since the cache is per-model and invalidation is typically silent.